To see how a draft rebalance plan would shift a household's allocation, an advisor can read each asset class across three percentages: Target %, Current % and After Draft Plan %. Those three columns, preceded by an Asset Class column, form the "Before / After" table. In Claude for Financial Advisors, the drift-analysis template of the portfolio-rebalance-review skill positions this table immediately after the draft plan and drops it on an analysis-only pass.